The `sha` field on a `github`, `url`, or `git-subdir` plugin source is one way to pin an individual plugin entry in a Claude Code marketplace. A plugin source says where Claude Code fetches that one plugin from, separately from where it fetches the marketplace file. The field matters when the marketplace's own `ref` is already set to a commit SHA (Claude Code v2.1.324 or later), because an entry with its own remote source can still update despite that pin.